Samir maintains an open-source charting package on GitHub. Pull requests from his own branches get Claude's comments, but contributions from outsiders who copied the project to their own accounts get none. He has reread his workflow twice, looking for a typo.

The workflow is behaving as expected. A Claude Code GitHub Action review workflow reads its credential from a GitHub secret, for example `anthropic_api_key: ${{ secrets.ANTHROPIC_API_KEY }}`. On public repositories, GitHub withholds secrets from runs triggered by fork pull requests, meaning pull requests that come from someone's separate copy of the repository. As a result, the review runs only on pull requests from branches in the same repository. Samir should plan on the workflow covering his project's own branches, and the key should stay in GitHub Secrets rather than being written into the file.